A staff engineer at a logistics firm uses an AI assistant for five-minute jobs such as a small bug fix or a short test. He wonders whether any company expects these tools to take on work that runs for most of a day.

Rakuten did, according to Anthropic's case study of the company's use of Claude Code. The study reports that Rakuten was expanding Claude Code from handling quick tasks to managing complex, multi-hour workflows, and that these longer workflows were expected to become routine parts of development. The same study describes an earlier example of long-running work: Claude Code implemented an activation vector extraction method in vLLM, an open-source library, in seven hours of autonomous work in a single run, with only occasional guidance from engineer Kenta Naruse. The routine use of multi-hour workflows is presented as a direction under way, not a finished change.